Standard and Premium seats on the Claude Team plan differ in how much usage they include per session, measured against the Pro plan. A Standard seat includes 1.25x the Pro plan's per-session usage allowance, and a Premium seat includes 6.25x. In addition to the per-session allowance, each seat type has a weekly usage limit that applies across all models.